Having read that little about an agent can change once a conversation starts, the developer of a genealogy research tool built a side table for renaming family-tree projects, tagging them and recording a raised spending cap.

The restriction behind that table is narrower than it seemed. In Claude Managed Agents, the rule that only `tools` and `mcp_servers` can change after creation applies to a session's agent-configuration fields, the group that also includes `model`, `system` and `skills`. A session's `title`, `metadata` and `budget` sit outside that group and have their own session-update paths.

The project name can be updated as the session's `title`, the tags as its `metadata`, and the spending cap as its `budget`. A budget's amount is in cents, so "500" is $5. A session that reaches its budget cap pauses with the status `idle`.